**Building a log alert: which error means Anthropic can't get to our KMS?**

**Answer:** On the Messages API, match a 503 status with the code `cmek_key_unreachable`. CMEK stands for customer-managed key, the encryption key you hold in your own key management service and attach to a Claude Platform workspace. The error means that this service can't be reached, and you can retry the requests that receive it.

Expect the alert to lag the outage. Requests can keep succeeding for up to an hour after the service becomes unreachable, and only then do they fail. No one is notified of this event, and the fix is to restore access to your key management service. Access to customer-managed keys comes with Enterprise Frontier Safeguards (beta) or Enterprise Data Controls.